The team behind a freight-dispatch agent on Claude Sonnet 5.5 likes its home-made trimming of old turns and will not adopt the `compact-2026-09-04` beta. What must it accept?

Under preserved thinking on the Claude API, a replayed `thinking` block verifies only if the history before it is unchanged. Without that beta, thinking in turns retained after a client-side window or keep-tail compaction cannot verify, so the team gives it up in one of two ways with equivalent effect:

1. Send `drop_block` as the `prefix_mismatch_behavior` mode from the compaction onward.
2. Strip the retained turns' thinking in the harness, as a deterministic, recorded strip.

Timing matters for the second option. The strip must never happen in the middle of a tool round, for instance while the agent is still waiting on a truck-location result. With either option, the team measures the impact, decides, and records the decision.